**Team policy: approving edits to our live Linked billing app**

This policy covers the Linked billing app that our customers link to their organizations so that Claude API usage is billed to them. The feature is part of Claude Platform OAuth, which is in beta and can change.

**1. Reviewed edits need sign-off.** Changes to the name, logo, homepage or redirect URIs start an Anthropic review. From then until approval, only test users, the people on the app's **Test users** list, can make new connections. Rejection doesn't lift that limit.

**2. Unreviewed edits don't.** Permissions and client authentication can be changed without starting a review. Should our organization move to invoiced billing, Anthropic would review neither publishing nor any change, and this policy would be rewritten.

**3. Review is not a staging area.** Whatever the Claude Console saves is in effect at once. Customers see a new name while the status still says **In review**, so wording and artwork must be final before anyone saves.

**4. The person who saves watches for the result.** Anthropic usually emails the outcome of a change to whoever saved it, just as the outcome of the original submission usually goes to whoever published. Since the email isn't guaranteed, that person also checks the app in the Console.

**5. Recognizing the outcomes.** An approved app shows **Active** on the OAuth apps page, and its **Who can link** setting reads **Any Claude user**. **Not approved** means that Anthropic looked at the app or the change and declined it. A submitted app with that result can't be published again by its developer alone, so escalate to the product owner right away.